**Getting ready for a call with a funder**

*I've got a call with a foundation next week and feel underprepared. Can Claude help me get my talking material together?*

Yes, with the /donor-and-funder-relations skill in Claude for Nonprofits, which runs in Claude Cowork. Tell Claude two things: who you're speaking with and what you hope to get from the conversation. Claude then puts together a brief, drawing on your organization's records and on public sources. Add one more request while you're there: ask Claude to tell you what it couldn't find. Track down those missing details yourself ahead of the call.